**Q: I captured commit, lockfile hash and model id once at the start of my Claude eval tuning. That's a one-time formality, right?**

It gets checked again before every round's run. When hill-climbing a Claude-powered app against a fixed eval, the environment fingerprint stored with the baseline (repo commit, lockfile hash, local patches or stubs, disabled tools, model id) is what tells you whether a round is still comparable with the starting score. Suppose a tool that was disabled at baseline is now enabled, or the model id differs. The fingerprint has changed, the comparison with the old baseline is broken whichever way the score moves, and the remedy is to take a new baseline.